Because tearing down the whole Claude Code Agent deployment deletes all data, the procedure opens with an optional backup of the EFS file system before the stack is destroyed:

```bash
aws backup start-backup-job \
  --backup-vault-name <VaultName> \
  --resource-arn <EfsArn>

cdk destroy
```

A manual third step may still be needed afterward: the ECR repository of container images is emptied, and EFS is deleted by hand if a RETAIN policy applies to it. The three steps together are the "Full Cleanup" for the AWS CDK stack in Anthropic's archived riv2025-long-horizon-coding-agent-demo repository.